`created_at`, `archived_at` and `updated_at` are the three read-only timestamp strings on the Anthropic Terraform provider's `anthropic_beta_bedrock_memory_store` resource, which manages a memory store on Amazon Bedrock. `created_at` says when the store was created. `archived_at` says when it was archived and is null if that hasn't happened. `updated_at` says when the store was last changed; archiving the store sets it too, but only the first time.